**Q: Do I have to be at a computer to get rid of my Claude account? I mostly use it on my phone.**

You don't need a computer. You can permanently delete a Claude account on the web at claude.ai or in either mobile app, Claude for iOS or Claude for Android. In the mobile apps the option is under "Profile"; on the web it's under Settings > Account. There is one exception: in some scenarios you have to contact Anthropic's support team to delete the account, and your account settings will say so if that applies to you. If you want to keep your data, export it on web or desktop beforehand, since a deleted account can't be recovered.